An ecology lecturer wants Claude to check a paper on bird populations against the authors' field measurements. She has started copying paragraphs and spreadsheet rows into the message box one chunk at a time, and it is slow going.

Claude.ai lets her add the files themselves to the conversation, in either of two ways. She can click the (+) button in the chat bar and browse through her files, or she can drag and drop the manuscript and any additional data files into the chat box area. For a statistical check she adds both the published manuscript, such as a PDF, and its raw data, such as an XLSX file. With both in the conversation, she asks Claude to extract the paper's statistical claims and rerun each analysis on the data.